**Returning a failure message from an MCP tool with an output schema**

*Q: When my upstream API fails, my MCP tool returns a plain text message like "couldn't fetch data". I just added an output schema. Can the failure branch stay as it is?*

A: It has to change. A Model Context Protocol (MCP) tool that declares an output schema, a description of the structured data it returns, must return structured content conforming to that schema. A bare text result doesn't meet that requirement, so the failure path has to be an error result. Error results are exempt from output schema validation, which lets you keep your text message. In the Ruby MCP SDK:

```ruby
MCP::Tool::Response.new([{ type: "text", text: "couldn't fetch data" }], error: true)
```